**`plugin_not_available` in the Claude Tag API**

`plugin_not_available` accompanies a `400` response when a Bundle plugin update includes an added plugin that fails a condition for adding. An added plugin is one the Bundle doesn't already hold, and these are the only ones the API checks. If it refuses any of them, nothing from the request is stored. Organizations with restricted changes might not be able to add plugins at all. The Claude Tag API is in beta and serves Claude Enterprise organizations only.